Searches that return nothing and fetches that yield no page can occur in Claude Managed Agents even after both web tools have been switched on for the agent. Check the environment next. If its networking type is `limited`, the tools `web_fetch` and `web_search` are restricted to an explicit set of hosts, and with no hosts in that set they come back empty. Name the job's sites in the `allowed_hosts` list and the tools can reach them. The sandbox gains access to those same hosts, so the list governs more than the two tools.